**How to set up the session memory compaction recipe in Python**

These steps prepare an environment for the Claude Cookbook recipe "Session memory compaction" (January 2026), which summarizes long Claude conversations in the background so they can be compacted instantly.

**1. Check the requirements.** You need Python 3.11 or higher, an Anthropic API key and the Anthropic SDK. You should also have a basic understanding of Claude API usage and message formatting. Knowing Python threading concepts helps, but it is not required.

**2. Confirm the recipe matches your project.** It covers manual control patterns for conversational applications. If you want automatic SDK-based compaction in an agentic workflow, use the separate Automatic Context Compaction recipe instead.

**3. Install the two dependencies.**

```bash
pip install -U anthropic python-dotenv
```

**4. Load the environment, create the client and name the model.** The recipe calls `load_dotenv()` before it constructs the client, and it uses Claude Sonnet 4.6 through the identifier `claude-sonnet-4-6`.

```python
import anthropic
from anthropic.types import MessageParam, TextBlockParam
from dotenv import load_dotenv

load_dotenv()

client = anthropic.Anthropic()
MODEL = "claude-sonnet-4-6"
```

The two imported types, `MessageParam` and `TextBlockParam`, annotate the messages and text blocks that the recipe prepares for prompt caching.

**5. Add the token estimator.**

```python
def estimate_tokens(text: str) -> int:
    """Rudimentary token estimation: 1 token per 4 characters."""
    return len(text) // 4
```

The function divides the character count by four with integer division, so a string of 2,000 characters yields 500. Its own docstring calls the method rudimentary, so read the result as an approximation and not as an exact token count.